Sometimes Claude calls independent tools one after another because the prompt does not push hard enough for simultaneous calls. On the Claude API, the remedy is a firmer system prompt. It tells Claude, for independent operations, to "invoke all relevant tools simultaneously rather than sequentially", and it closes with "Err on the side of maximizing parallel tool calls rather than running too many tools sequentially." Its examples cover reading 3 files with 3 parallel calls and running read-only commands like `ls` or `list_dir` together. The instruction is wrapped in `<use_parallel_tool_calls>` tags.